**What's the order of operations for migrating Claude Desktop off our cloud provider and onto Claude Enterprise? I assume our existing security controls come along.**

That assumption is wrong: cloud provider controls don't apply in Claude Enterprise, and reviewing which ones stop applying is part of the first step. Work in this order:

1. Check what is migrated and which security controls stop applying.
2. Prepare your computers and your organization's settings.
3. Change the configuration, on a few computers first.
4. Send users the steps each of them follows.
5. Check that each computer has finished migrating.

Each user's work migrates after the configuration change, when that person signs in to Claude Enterprise on the same computer.